**Writing a runbook for retiring agent memory stores. What should I warn the on-call engineer about for each method?**

Claude Managed Agents (memory stores are in beta) gives you two methods, and neither can be reversed.

Archiving freezes the store. It becomes read-only and can no longer be attached to new sessions, and no unarchive operation exists. In Python, where `store` is the memory store object:

```python
client.beta.memory_stores.archive(store.id)
```

Deleting, through `DELETE /v1/memory_stores/{memory_store_id}`, removes the store permanently and takes all of its memories and versions (the snapshots recorded on each change) with it.

The runbook's warnings follow from that: don't archive a store that future sessions still need to attach, and don't delete one whose contents or history someone may want to read.